A children's publishing editor has a shelf of short stories and a list of skills that students must practice. Deciding which story suits which skill takes her hours, and she wonders whether any reading company has given this sorting job to AI.

Amira Learning has. According to Anthropic's case study, one of the ways the company uses Claude in its AI reading tutor, Amira, is content analysis: Claude analyzes texts to match specific comprehension skills with appropriate passages. The case study offers an example. For the skill of explaining the influence of the setting on the plot, Claude might select a story with a vivid and rich setting. Content analysis sits alongside Amira's other uses of Claude, which are generating comprehension dialogues and creating questions, hints and response pathways.